A museum's audio-guide builder uses Claude to collect floor plans from partner galleries' websites. Claude clicks a PDF link, the file begins arriving, and the developer needs a way to say so in the reply.

With the browser use tool (`browser_toolset_20260801`, used through the Messages API), the report belongs in the `browser_state` content block, where the application describes its tabs. Add an entry to that block's `state_changes` array on the result of the call during which the event happened, whether a click or a navigation triggered it:

```json
{
  "type": "browser_state",
  "tabs": [
    { "tab_id": "tab-1", "title": "Floor plans", "url": "https://example.com/plans", "active": true }
  ],
  "state_changes": [
    { "type": "download_started", "download_id": "dl-1", "url": "https://example.com/plans/east-wing.pdf" }
  ]
}
```

The API renders each entry as one line of text for Claude, so the developer writes no sentence about the file. Error results are the exception: they never carry `state_changes`.